**Building an allowlist of model IDs for our refusal-cost tracker. What goes on it, family by family?**

Refusals and fallback pricing on Claude Platform, the rules for which declined requests are billed and what a retry on another model adds, lists twelve supported models:

- **Fable:** `claude-fable-5`, `claude-fable-5-1`, `claude-fable-5-2`
- **Mythos:** `claude-mythos-5`, `claude-mythos-5-1`, `claude-mythos-5-2`
- **Opus:** `claude-opus-5`, `claude-opus-5-5`, `claude-opus-5-6`
- **Sonnet:** `claude-sonnet-5-5`, `claude-sonnet-5-6`
- **Haiku:** `claude-haiku-5-5`

Your tracker also needs per-model prices, because a billed refusal costs what any other request costs at the prices of the model that ran it, and a retry is charged separately at the fallback model's prices.